An operations analyst named Aiko downloads the history of a long-running agent thread and gets only the first batch. She tries adding a page number such as 2 to the URL, and she also plans a "previous" button for her internal tool.

Paging on the beta List Session Thread Events endpoint of Claude Managed Agents on Amazon Bedrock works with cursors. The optional `page` query parameter is a string that takes the opaque cursor found in the `next_page` field of a previous response. Opaque means the value is meant to be passed back as received, so a page number is the wrong input:

```
GET /anthropic/v1/sessions/{session_id}/threads/{thread_id}/events?page=<next_page value>
```

Pagination here is forward-only, so a response supplies no cursor for stepping backward. Aiko sends the first request without `page`, follows each `next_page` in turn, and keeps the events she has fetched so that her tool can scroll back through them locally.